**Why a scripted ultrareview refuses to start**

A script that launches a Claude Code ultrareview with no terminal attached can be refused because of a workspace trust check that arrived on October 22, 2026, in version 2.1.309. An interactive user is simply asked, but a script has nobody to answer. One fix is an environment variable that disables the check. The other is the valueless `--trust-workspace` flag of `claude ultrareview`, placed after any base branch or PR number.

```bash
CLAUDE_CODE_DISABLE_ULTRAREVIEW_TRUST_CHECK=1 claude ultrareview main
claude ultrareview main --trust-workspace
```